**Q: In a design review someone said remote MCP servers are "just developer plumbing" with no effect on what a Claude-based product can do. Fair summary?**

That undersells them. A remote MCP server makes services and tools accessible remotely over the MCP protocol (MCP stands for Model Context Protocol), and that access widens the capabilities of two groups. Developers on the Claude API get more services and tools to build with, and end users of the resulting product get more that they can accomplish with Claude.

Developers do handle the wiring, using the Anthropic MCP connector API, which may be where the "plumbing" impression came from. These servers are third-party services, so review a server's security practices and terms first and connect only to ones you trust.